# The scope of `oversized_image` in the Claude API

Claude normally shrinks an image that exceeds the model's resolution limits. An image content block in a Messages request can decline this by including `"transformations": { "oversized_image": "error" }`, which turns a would-be resize into a rejection. The setting governs resizing and nothing else.

Other image handling continues as usual: the image is still padded, which discards no content, and format conversion and orientation correction still happen. The hard limits are enforced independently as well. An image longer than 8,000 px on its longest side, or over the stricter per-image limit that applies to many-image requests, is rejected separately whatever the setting says.

The guarantee is that no image set to `"error"` reaches the model resized. It extends to the uncertain case: when the API cannot determine such an image's dimensions, it rejects the image. The error then reports that the source dimensions could not be determined, in place of the usual message about the size the image would be reduced to.

The field belongs to image blocks. A `document` block does not accept it, and the pages of a PDF are rasterized, meaning converted to images, on the server at dimensions outside the developer's control. Nesting is no obstacle, however: an image block placed within a document's content can set `transformations` like any other image block.

One other endpoint applies the same rule. Token counting honors `transformations`, so an embedded image that Messages would refuse for needing a resize is refused there too, before any inference runs. This early test is unavailable for images given by URL or file ID, since counting rejects those sources instead of fetching them. Their check waits until the Messages request.